**My averaging code coerces missing values to 0. A reviewer flagged this for Claude Enterprise Analytics API metrics. Is she being picky?**

Your reviewer is right. Inside a per-product metric object, such as `chat_metrics` on a user-activity record, `null` and `0` say different things. Zero is a count, and it is what you see when a product went unused. A `null` field means the value is not available.

When you filter user activity by project, for example, `distinct_skills_used_count` in `chat_metrics` is `null`. Turning that into 0 would report that the user used no skills, when the API gave no figure at all, and it would drag your average down. Exclude `null` values from the calculation or show them as unavailable. The Claude Enterprise Analytics API reference shows which fields can be `null`.